**`permission_policy` on a per-tool entry**

`permission_policy` is an optional attribute of per-tool entries, including `glob`, `grep`, `read` and `web_fetch`, in `tools.agent_toolset_20260401.configs`. That list holds per-tool configuration overrides in `anthropic_beta_agent`, the Anthropic Terraform provider's resource for a Managed Agents agent. The policy applies to the tool whose entry contains it, and it controls whether that tool's calls are auto-approved or require confirmation.

```terraform
tools = [{
  agent_toolset_20260401 = {
    configs = [
      { grep = { permission_policy = { always_allow = {} } } }
    ]
  }
}]
```